# API versions and betas on Bedrock's InvokeModel API

InvokeModel is the Amazon Bedrock API on the `bedrock-runtime` endpoint that the Anthropic SDK and the `ant` CLI use to reach Claude. Two pieces of request metadata need care there: the API version and the list of betas, the names that switch on beta features.

**Betas travel in the body.** InvokeModel looks for them in an `anthropic_beta` array inside the request body and does not read them from a header. Python developers don't assemble that array: they call `client.beta.messages.create` on an `AnthropicBedrock` client, pass `betas=["<beta-name>"]` plus the parameter that the beta defines, and the SDK writes the names into the body.

**The version depends on the client.** Claude models numbered 4.6 or lower don't support API version `2026-10-21` on Bedrock, the default of the latest SDK, and can answer it with a 400 error. Each client handles this differently.

In Python, install the earlier major version:

```bash
pip install -U "anthropic[bedrock]<2"
```

In Rust, add a default header. `from_env()` draws on the default AWS credential providers, such as `~/.aws/credentials` or `AWS_ACCESS_KEY_ID` and `AWS_SECRET_ACCESS_KEY`:

```rust
use anthropic::platforms::bedrock;

let client = bedrock::ClientBuilder::from_env()
    .region("us-west-2")
    // Required for models numbered 4.6 or lower
    .default_header("anthropic-version", "bedrock-2023-05-31")
    .build()?;
```

With Boto3, the Anthropic SDK's default plays no part, because the caller writes the version into the JSON:

```python
import boto3
import json

bedrock = boto3.client(service_name="bedrock-runtime")
response = bedrock.invoke_model(
    modelId="global.anthropic.claude-opus-5-6",
    body=json.dumps({
        "anthropic_version": "bedrock-2023-05-31",
        "max_tokens": 256,
        "messages": [{"role": "user", "content": "Hello, world"}],
    }),
)
content = json.loads(response.get("body").read()).get("content")
```

This last example calls Claude Opus 5.6, a Covered Model whose data retention requirement must be met first.